# Lab exercise: from a bare Mac to a first agent definition

This lab uses Claude Managed Agents (beta) on the Claude API, with macOS, the Python SDK and a Claude Console account.

**Part 1: tools.** The `ant` command-line tool can be installed by curl script (macOS, Linux, WSL), by Homebrew (macOS) or from source with `go install`. We use Homebrew.

```bash
brew install anthropics/tap/ant
ant auth login
pip install anthropic
```

**Part 2: the agent.** The client below receives no key. After `ant auth login`, both the SDK and the CLI find your signed-in credentials on their own, provided that `ANTHROPIC_API_KEY` is unset.

```python
from anthropic import Anthropic

client = Anthropic()

agent = client.beta.agents.create(
    name="Lab Helper",
    model="claude-opus-5-6",
    system="You help students tidy up Python scripts.",
    tools=[
        {
            "type": "agent_toolset_20260401",
            "configs": [
                {"name": "web_search", "enabled": False},
                {"name": "web_fetch", "enabled": False},
            ],
        },
    ],
)

print(agent.id, agent.version)
```

**Part 3: vary the model.** Swap `claude-opus-5-6` for another supported Opus ID. The others are `claude-opus-4-5-20251101`, `claude-opus-4-6`, `claude-opus-4-7`, `claude-opus-4-8`, `claude-opus-5` and `claude-opus-5-5`.

**Part 4: take stock.** You have finished the first of four steps. An agent covers the model, system prompt, tools, MCP servers and skills, and it has not yet done any task. What remains is to set up an environment (the configuration for where sessions run), start a session (the agent running within that environment, performing a specific task and generating outputs), and stream the agent's responses.